Renaming a session, changing the metadata attached to it, or revising its spending cap is a different kind of edit from changing what the agent can do. The Claude Managed Agents beta limits mid-session changes of agent configuration to `tools` and `mcp_servers`, and that limit could be misread as freezing everything else. It does not, because separate session-update paths exist for `title`, `metadata` and `budget`. The budget amount is counted in cents, which makes "500" equal to $5.